**My understanding is that Litera's Claude connector is only for firms that already use Litera. Correct? And what has to be in place first?**

Correct: the Litera connector for Claude is for current Litera customers. Three things must be in place before you can use it. You need a Litera Platform account. Your tenant administrator must have enabled the connector and granted entitlements. Onboarding must also be complete. Beyond those basics, particular features carry their own conditions: document comparisons require a Practice of Law Pro or Advanced license, while Firm AI Search and the Foundation tools require the matching Litera Foundation products.